**Building a Claude financial analysis incrementally**

Incremental building means having Claude retrieve data before analyzing it. A typical workflow uses three prompts in order:

1. "First, retrieve Amazon's segment revenue for the last 8 quarters and show me what's available"
2. "Now calculate the growth rate for AWS specifically"
3. "Finally, compare AWS growth to Azure's growth over the same period"

The method identifies data gaps before they affect conclusions. It is particularly useful for unfamiliar companies or sectors, where the available data may be unknown until the analysis starts.